**Q: Got a desktop extension for Claude. Where does it run?**

In the Claude desktop app, and you need to be signed in to claude.ai. A desktop extension is a local connector: it runs a Model Context Protocol (MCP) server on your own computer, which makes it a good fit for local files or tools, sensitive enterprise data, and work that needs offline capability. Both conditions matter, so use the desktop app and sign in to your claude.ai account there. If what you actually have is the URL of a remote MCP server, the other route applies, and you add that server by its URL as a custom connector.